No web address in an earnings update report may be left as plain text. Each one is formatted in Word as a blue, underlined link that a reader opens with Ctrl+Click, and the visible words describe the target instead of showing the raw URL. Where applicable, each citation of a source should carry such a link. The earnings-analysis skill, part of the earnings-reviewer plugin in the anthropics/financial-services GitHub repository, files these rules under Hyperlink Requirements.